**Q: My understanding is that the Anthropic SDK for Ruby isn't supposed to pre-check or tidy up a caller's request before sending it. Do the review rules really say that?**

Yes. REVIEW.md, the code review instructions in anthropics/anthropic-sdk-ruby, covers this with two items that reviewers report as Important, as they do functional bugs.

The first is a client-side copy of validation that the API does: if the API already performs a check, repeating it in the SDK is reportable. The second is code that changes or inspects a request the caller built in any of four ways: validating part of it, reordering part of it, filling in a default for part of it, or dropping part of it.